**`invalid_request_error` as soon as I set `tool_choice` to my database tool. The tool is set up for programmatic tool calling on the Claude API. Why?**

Look at that tool's `allowed_callers` field, which says who may call the tool. In programmatic tool calling, where Claude invokes your tools from code in a code execution container, `tool_choice` cannot name a tool whose `allowed_callers` leaves out `"direct"`. Naming one produces the `invalid_request_error` you are seeing.

You can resolve it in either of two ways. If you want to keep naming the tool in `tool_choice`, add `"direct"` to its `allowed_callers`. Otherwise, take the tool out of `tool_choice` and let Claude call it from code.